The DocSend connector is a listing in the Claude marketplace that links Dropbox DocSend to Claude. Once it is connected, a user can manage document workflows and data rooms, analyze engagement, and take action by making requests in natural language. The listing sums up its purpose as "Manage data rooms, track engagement, and move deals forward with Dropbox DocSend in Claude."